An environment worker for a self-hosted sandbox on Claude Platform on AWS authenticates as an IAM principal, and that principal needs permissions. Reading its environment and processing work use `GetEnvironment` and `ProcessEnvironmentWork`. Sessions are covered by `GetSession` and `UpdateSession`, skills by `GetSkill`, and API key authentication by `CallWithBearerToken`. AWS packages exactly these actions as `AnthropicSelfHostedEnvironmentAccess`, the tightest managed policy that is enough for the worker to run.